**Q: I'm about to run the cold-start interview for the IP Counsel plugin. When does it ask what kind of legal practice I'm in, and what are the choices?**

It asks early, and only once. In Anthropic's claude-for-legal repository, the ip-legal (IP Counsel) plugin has a `cold-start-interview` skill that learns your practice and writes a practice profile. The skill tells Claude to ask for your practice setting in Part 0, because the answer decides how the approval matrix in Part 4 branches. You pick from five options:

- Solo / small firm (no hierarchy)
- Midsize / large firm
- In-house
- Government / legal aid / clinic
- "My practice doesn't fit any of these"

The last option lets you say that none of the categories apply, and the interview adapts.